**Do I have to send a version header when updating a member's role?**

New to all this, sorry if it's basic! I see a line with a date in it in the curl sample for changing a user's role, and I'm not sure whether it's mandatory or what it's called.

**Answer:** That line is the `anthropic-version` header. On the Claude API's Update User endpoint (`POST /v1/organizations/users/{user_id}`), which changes a member's organization role, the header is optional and its value is a string. The example request for this endpoint includes it with the value `2026-10-21`. In curl, you add it like this:

```bash
-H 'anthropic-version: 2026-10-21'
```

The example sends it alongside a `Content-Type: application/json` header and an `Authorization: Bearer` header that carries the API key.